For as long as a day, Claude Code can hold on to the finding that your account can't invoke a particular model. The finding comes from the startup model checks that run on Amazon Bedrock and on Google Cloud's Agent Platform, and it is remembered on the machine where the check ran. To stop Claude Code from keeping this memory, use v2.1.285 or later and set the environment variable `CLAUDE_CODE_SKIP_MODEL_ACCESS_MEMORY` to `1`. In Windows PowerShell:

```powershell
$env:CLAUDE_CODE_SKIP_MODEL_ACCESS_MEMORY = "1"
claude
```